Setting up one smart-home scene takes a home-automation agent about thirty turns, and each turn resends the device list and the conversation so far. The developer suspects that the repeated text is being paid for at full price and wants a quick way to tell.

The cache-read share in Claude's `usage` object answers this. Prompt caching serves a repeated prompt prefix at the cache-read price, and in an agent loop most input tokens should be cache reads. Compare `cache_read_input_tokens` with the sum of `input_tokens` and `cache_creation_input_tokens`. If the reads are small next to that sum, check two things. First, confirm that caching is engaged at all. Second, confirm that the prefix stays the same between requests; a device list reshuffled on every turn would change it.